Why would the Claude API reject a no-thinking request to Claude Opus 5 at one effort level and accept it at another? The cutoff sits between `high` and `xhigh`. At `xhigh` or `max`, thinking cannot be disabled and the call ends in a 400, while at `high` and below it can. On this model thinking is on by default and effort defaults to `high`. The two C# settings that have to agree are `OutputConfig.Effort` and `ThinkingConfigDisabled`, the Anthropic SDK class that switches thinking off.